# Troubleshooting: a topic is ruled out of scope in MCP's Financial Services Interest Group

The Financial Services Interest Group (FSIG) of the Model Context Protocol (MCP) community excludes several subjects that participants from financial institutions might expect to raise. The entries below match common symptoms to their causes.

**A write-up mentions pricing, costs, margins or customer lists.**
Competitively sensitive or non-public business information is out of scope under the MCP Antitrust Policy. Market segmentation and competitive strategy fall in the same category. Remove that material before sharing.

**A walkthrough configures one host application step by step.**
FSIG does not take on product-specific compliance guides. Configuration steps for an individual host application, cloud platform or institution count as that product's documentation rather than protocol work.

**A question asks what a rule legally means, or asks the group to approach a regulator.**
Legal, regulatory and commercial advice or coordination lie outside FSIG. The exclusion covers legal interpretation, regulatory policy positions, procurement, commercial terms, and engagement with regulators or industry bodies on their behalf.

**A proposal prescribes one institution's approach for everyone.**
FSIG works toward interoperability across institutions. It identifies reusable patterns and gaps, and it steers away from institution-specific prescriptions and duplicative protocol development.

**Reframing the topic.**
The underlying problem may still fit once restated. FSIG collects cross-institution use cases, documents common constraints, and shares public examples of how existing MCP primitives and complementary implementation patterns combine within the current spec. A submission describing a constraint that several institutions share, illustrated with a public example, matches that in-scope activity.